Marco coaches a youth soccer team and uses the Claude app on his iPhone mostly to write texts to parents. He keeps his schedule on a paper planner, so when a question about free evenings brought up a request to see his calendar, he wondered whether saying no would shut off everything else.

It won't. Claude for iOS requests permissions only if they are needed for specific features, and a user can always decline while still using other capabilities. Marco taps Don't allow on the calendar prompt. He can still ask Claude to draft a message about Saturday's practice, which needs no permission because it uses the device's built-in sharing system. He can also approve Reminders access separately when Claude prompts for it. If he changes his mind, the Calendar permission is in Settings > Claude. These integrations are supported on all Claude plans.